A supplier can fall short of accepting a mandated clause in two ways, and both keep its bid provisional instead of ready for buyer review. It can take exception to the clause, which leaves the point open until the buyer accepts that exception. It can also say nothing, and silence is read as neither agreement nor refusal. The supplier-quote-request skill in the Claude for Manufacturing plugin records that silent case as "not stated".